**Q: I copied a chat request and replayed it with `curl` against the Chat SDK × Claude Managed Agents quickstart, and got an empty assistant turn. My guess is it's being treated as a duplicate because the message ID is the same. Right?**

Yes. Vercel's Chat SDK dedupes processed message IDs through its state adapter, the component that holds the SDK's internal state such as message dedup and locks. A replayed request carries an ID that was already processed, so the assistant turn comes back empty.

Mint a new message `id` for every request you send by hand. The browser page doesn't run into this, because `useChat` always mints a fresh ID for each message.